**The bash tool and the stateless Claude API**

The bash tool (`bash_20250124`) lets Claude request shell commands that run in a persistent session, but that session isn't held by the Claude API. The API is stateless, so nothing about the shell session travels between requests. The session's lifecycle belongs to the developer's application, which determines three things: when the session starts, how long it lives, and when to restart it.